content-modeling is a skill in the Agility CMS plugin for Claude that explains, designs or changes the structure of an Agility CMS instance. That structure includes content models, component models, page models, fields and containers. The skill's description says to use it when a developer or architect asks how content is structured.